An events agency runs a planning assistant that needs to reach a venue-booking service operated by another vendor. Shell commands and web searches don't expose that vendor's booking actions, so the developer has started writing relay code that carries requests between the model and the service.

In Claude Managed Agents, which is in beta, the route to external tool providers is MCP servers. They sit among the built-in tool categories next to Bash, file operations, and web search and fetch. If the vendor offers an MCP server, the developer includes it in the agent, the definition that holds the model, system prompt, tools, MCP servers and skills. That agent is created once and referenced by ID across sessions. During a session, Claude runs tools autonomously and results stream back through server-sent events.